Agentic systems, AI agents that carry out development tasks on their own, approach code quality systematically, according to Anthropic's article on the key benefits of agentic coding. They analyze every change against established patterns and best practices. The article lists four kinds of issue they identify that a developer might overlook: race conditions in concurrent code, memory leaks in long-running processes, security vulnerabilities in input handling, and N+1 query patterns that degrade database performance.